**Q: Our Claude support agent learns mid-chat that a ticket was escalated. I was planning to rebuild the system prompt with that state. Is there a way that's kinder to prompt caching?**

Leave the top-level `system` field alone and append the new instruction to the `messages` array as `{ role: "system", content: "..." }`. Prompt caching matches on the request's prefix, so editing `system` invalidates what was cached after the change. An appended system message preserves the cached prefix and still carries operator authority, which suits injected state like an escalation, or a mode switch.

Only some models on the Claude API accept these mid-conversation system messages. The entry must follow a user message (or an `assistant` message ending in server-tool use), must be last or be followed by an `assistant` turn, and can never be `messages[0]`.